**`prefix_mismatch_behavior: "drop_block"`**

`"drop_block"` is the lenient value of `thinking.block_binding.prefix_mismatch_behavior` in the Claude API, used together with the `thinking-binding-controls-2026-08-01` beta header. When a request replays a Claude Sonnet 5.5 thinking block whose conversation prefix (system prompt, `tools` array, earlier messages) has changed, the API removes that stale block instead of rejecting the request, and it reports the removal in `input_transformations`. The model then proceeds without the reasoning the block held. This is the `thinking` value to pass to `client.beta.messages.create` in the Python SDK:

```python
thinking = {
    "type": "adaptive",
    "display": "summarized",
    "block_binding": {"prefix_mismatch_behavior": "drop_block"},
}
```